> We email the customer a finished report once the agent is through. The agent farms work out to lots of sub-agents in Claude Managed Agents. When is it safe to send?

That fan-out is a workflow run (beta): a program the agent writes, which the server executes in the background. An idle session alone proves nothing about completion. Send the email only after two things have happened, in this order:

1. Each run you saw announced by `workflow_run.created` has produced its `workflow_run.status_ended`.
2. Afterward, a `session.status_idle` event arrives whose `stop_reason` is `end_turn`, and nothing you sent, such as an interrupt, brought it about.

Order matters here. An `end_turn` that lands while any run remains open doesn't qualify, so keep reading the event stream until a later one comes.